A computer science student working on the Anthropic C# SDK for a course project has written two pieces of non-public code. One is used by several unrelated parts of the library, and the other supports just one feature. He asks his mentor whether they should live side by side.

They shouldn't. CLAUDE.md in `anthropics/anthropic-sdk-csharp` sorts internals by how widely they are used. Cross-cutting internals go in `Anthropic.Core`, which is both a namespace and the `src/Anthropic/Core/` directory; `JsonNodes`, `LazySseBody` and `StreamedToolInput` are the precedents there. Internals that serve one feature go in an internal sub-folder and sub-namespace next to that feature, the way `Helpers/Fallbacks/*` does. The widely shared piece therefore goes under `src/Anthropic/Core/`, and the single-feature piece sits beside its feature. Neither is added directly to `Anthropic.Helpers`, the curated surface that users import.